**Q: The sample hiring_decision.md in the claude-cookbooks chief of staff agent example weighs other ways to hire and scores them, right?**

Right. This sample report from the Claude Agent SDK example, written for the fictional TechStart Inc, sets four alternatives against hiring three US senior engineers at once and gives each a recommendation score out of 10:

- Staggered hiring, one engineer per month over 3 months: 9/10
- Contractors: 6/10
- Mixed seniority (2 senior + 2 junior): 7/10
- Offshore/nearshore team: 7/10

A cost-benefit summary table then lines up all five options, including the three-senior baseline, on monthly cost, 12-month total, runway impact, velocity and risk. The offshore row, for instance, shows $35K a month, $505K over 12 months and High risk. All of these numbers are sample data.